**`sc.pp.highly_variable_genes` before resolVI**

`sc.pp.highly_variable_genes` is the scanpy function that the scvi-tools skill in Anthropic's bio-research plugin runs on spatial data ahead of training resolVI, the spatial gene expression model in scvi-tools. It is called with `n_top_genes=4000`, `flavor="seurat_v3"` and `layer="counts"`, and the data is then subset to the genes flagged in `adata.var['highly_variable']`.

```python
sc.pp.highly_variable_genes(
    adata,
    n_top_genes=4000,
    flavor="seurat_v3",
    layer="counts"
)
adata = adata[:, adata.var['highly_variable']].copy()
```